**Q: In `k12-lesson-plan-creation`, can Claude find the academic standard by searching curriculum lessons with `find_curriculum_lessons`?**

No. The `k12-lesson-plan-creation` skill, in the GitHub repository anthropics/k12-teacher-skills, tells Claude never to call `find_curriculum_lessons` to locate a standard. For every subject, the standard is resolved with a different Learning Commons Knowledge Graph tool, `find_standard_statement`. The skill passes two extra parameters to that tool when their values are known: `academicSubject`, which names the subject, and `jurisdiction`, which is the U.S. state. In the math sequence, `find_curriculum_lessons` comes later, after the standard has already been resolved.